Which agents, MCP servers, skills, and plugins are people actually running in Claude, Claude Code, and Cowork? An inventory that answers this question is built by Sun Security from Claude Compliance API data. The activity is combined with context from endpoints, SaaS, cloud, and identity, which brings risky agent behavior and exposed sensitive data to light. To connect it in a Claude Enterprise organization, the Primary Owner enables the Compliance API, an access key is created, and the Sun Security setup guide covers the rest.